**Debug log says `left the stack, never drawn` for some of my mod's toasts in Claude Code fullscreen. Why?**

Those toasts expired before they got a turn on screen. In fullscreen rendering, Claude Code draws no more than three toasts at a time, so an additional toast can run out of time while still undrawn. For each toast that does, the debug log has another line ending `left the stack, never drawn`. If your mod raises several messages at once, say five `$.ui.toast` calls for five finished jobs, merge the messages and raise a single toast.